Lucía wrote one generic handler that treats every tool result as a dictionary. It ran fine until her research agent asked its connected MCP servers what resources they offer, and the handler broke on the first key lookup.

The cause is the shape returned by `ListMcpResourcesTool`, the built-in tool that lists MCP resources. In the Python Agent SDK its result is a list, not a dict, so `tool_use_result` holds a `list` for this tool. Each entry describes one resource with `uri`, `name`, an optional `mimeType`, an optional `description`, and `server`, which names the server that provides the resource.

```python
def show_resources(tool_use_result):
    for resource in tool_use_result:
        print(resource["server"], resource["name"], resource["uri"])
        print(resource.get("mimeType"), resource.get("description"))
```

Lucía's handler needs a branch that loops over the entries, using `.get()` for the two optional fields.